Tomasz teaches a shell scripting course on Linux laptops. He worries that a student's cleanup script, run by Claude with a wrong path, could delete the student's entire home folder.

Claude Code 2.1.347 added a check against this on macOS, Linux and WSL. It refuses to `rm` your home folder, the whole disk or a top-level system folder. The refusal holds even when the `rm` is inside a script, which is the case that Tomasz has in mind.

The check has two exceptions. It does not apply on self-hosted runners, and it does not apply when Claude Code uses a temporary config folder. If Tomasz set up the lab machines with a temporary config folder for each class, his students would not have this protection.